**Does a 404 from the Files API prove the file doesn't exist?**

*The Claude Files API gives me a 404 for a `file_id`, so I figure the file is gone. Right?*

Not necessarily. The "file not found" 404 covers two cases: the `file_id` doesn't exist, or you don't have access to it. Files are scoped to the workspace they were uploaded in, so check that your API key has access to that workspace.

The body has a top-level `"type": "error"`, an `error` object with type `not_found_error` and a message naming the file, and a `request_id`:

```json
{
  "type": "error",
  "error": {
    "type": "not_found_error",
    "message": "File `file_011CNha8iCJcU1wXNR6q4V8w` not found."
  },
  "request_id": "req_011CQFYcrRp7mCHLDsAYT8Qt"
}
```